**Experienced Go dev, first week with the Claude API. Which knobs cover the HTTP side: troubleshooting, interception, bringing my own client?**

Three functions in the Anthropic Go SDK's `option` package line up with those needs. For troubleshooting, `option.WithDebugLog(nil)` might be helpful while you debug. For interception, `option.WithMiddleware` adds request middleware. For your own client, `option.WithHTTPClient` replaces the default `http.Client`.

Each returns a `RequestOption`, the SDK's functional option type, which can be supplied to the client or to an individual request:

```go
client := anthropic.NewClient(
	option.WithDebugLog(nil),
	option.WithHTTPClient(&http.Client{}),
)
```

The package is imported from `github.com/anthropics/anthropic-sdk-go/v2/option`.